**Do stopped installs count when retiring a CA?**

They do. Suppose a Claude Enterprise MCP tunnel has two Helm installs in one cluster, one of them stopped, plus a Docker Compose install. All three certificate authority (CA) fingerprints are printed before any revocation: the Helm ones with their individual names and cluster contexts, the Compose one in its deployment directory. Any host added to the Compose install uses the same CA as its first host. On research preview tunnels, this holds from release 3.0.0. The step is called "List the CAs in use".